Sending an agent a message and seeing its event stream does not require navigating away from the agent's settings. A developer who has just finished configuring a Claude Managed Agents (beta) agent can stay on that page, start a test session, type messages and follow the events. The Claude Console feature that makes this possible is the inline session runner.